**Store-and-echo, the history rule of preserved thinking**

Store-and-echo is how an application keeps Claude API history valid on models with preserved thinking, such as Claude Fable 5.2, Opus 5.5+ and Claude Haiku 5.5. It saves the `messages` array exactly as sent, saves assistant content exactly as received, and replays both. It never regenerates the conversation from its own domain model. The reason is the `signature` on each `thinking` block, which records the `system` prompt, the `tools` and every earlier message. The API recomputes that record from the incoming request and requires a match.